**If notifications work for me, what does a TTL add?**

*My MCP client receives change notifications reliably. I don't see what information I'm missing.*

What you lack is any sense of how stable a list is. SEP-2549, the Model Context Protocol (MCP) proposal created 2026-04-09, makes the point with two servers: one whose tool list changes once a day and one whose list changes every second. To a client they look identical, because each just sends a notification when a change happens. Notifications report that something changed, but they carry no freshness signal. A TTL, or time-to-live, fills that gap with an explicit hint from the server about how long the response can be considered fresh.